Silence from the alert mailbox worries Dmitri, who looks after the class-booking agents of a climbing-gym chain. He restarted their self-hosted Managed Agents server overnight, and no message about risky sessions has come since.

Risk detection, the feature that reviews those sessions, emails about flagged sessions only when a daily check finds new high-risk ones. Several situations therefore produce no email:

- The daily check found no new high-risk sessions.
- The check failed.
- The check reached the daily spend limit.

His restart matters because a check fails if the server shuts down while it runs. After a restart fails a daily check, the email waits for the next daily check. Clicking **Run check** starts a check, but only daily checks lead to these emails.